**Does putting a repo name in a Claude Tag Bundle connect Claude to it? I figured any GitHub repo would do.**

The name alone isn't enough. With Claude Tag, Claude gets to repositories through its GitHub App, which is installed in a connected GitHub organization. That installation decides which repositories the App can reach.

Each repository that you add to a Bundle (what you attach in Slack to give Claude GitHub access) must meet two conditions: it belongs to a connected GitHub organization, and the GitHub App reaches it there. Before adding `acme/web` through the Claude Tag API, which is in beta for Claude Enterprise organizations only, confirm that `acme` is connected and that the App's installation covers `web`.